**Telling where an MCP server was defined, from a Claude Code hook**

An MCP server's definition can come from different places: a plugin, the SDK, or a configuration scope such as user or project. A hook that runs before an MCP tool call can see which one applies. From Claude Code v2.1.274 onward, `PreToolUse` input for such calls carries the origin as `source`, with values that include `plugin`, `sdk`, `user`, and `project`, and the server's name as `name`. Both keys sit inside the `mcp_server` object.